**New to the Anthropic Python SDK here. I've got a `tool_use` block for the text editor tool. Where are the file name and the action hiding?**

Both are in the block's `input`. A `tool_use` block is Claude's request to run the tool, and for the text editor tool (`text_editor_20250728` on Claude 4 and later models) its `input` holds `command` for the action and `path` for the file. Read them with `.get`, then branch with `match`:

```python
def handle_editor_tool(tool_call):
    input_params = tool_call.input
    command = input_params.get("command", "")
    file_path = input_params.get("path", "")

    match command:
        case "view":
            pass  # Read and return file contents
        case "str_replace":
            pass  # Replace text in file
        case "create":
            pass  # Create new file
        case "insert":
            pass  # Insert text at location
```

Validate `file_path` and the other inputs before any branch touches the filesystem.